**The `project-conventions` example: a Claude-only skill**

`project-conventions` is the example of a Claude-only skill in the skills reference of the claude-code-setup plugin (anthropics/claude-plugins-official). Its frontmatter sets `user-invocable: false`, so users do not call it; it acts as background knowledge that Claude applies automatically when writing or reviewing code.

```yaml
---
name: project-conventions
description: Code style and patterns for this project. Apply when writing or reviewing code.
user-invocable: false
---
```

The sample body has three headings: "Naming Conventions" (for instance, PascalCase for React components), "Patterns" (for instance, preferring composition over inheritance) and "Forbidden" (for instance, no `any` types).